Reviewing a pull request for an internal gateway, Hollis sees that it identifies Claude Code callers by the simplest-looking fields in their credential and rejects anything with a field it hasn't seen before.

Both choices should change. For session tokens in a Claude Code self-hosted environment, a public beta on Team and Enterprise plans, services should read identity from the `ccr:*` namespace claims, such as `ccr:org_id` and `ccr:account_id`, and from `act`, an object holding an RFC 8693 delegation chain.

The flat claims `account_email`, `organization_uuid` and `account_uuid` are backward-compatibility duplicates that may be removed. `account_email` repeats `act.email` and is absent whenever `act.email` is.

The strict field check is also wrong, because tokens can carry additional claims. The gateway should ignore claims it doesn't recognize.